**Thinking type `"adaptive"` as a requirement of `"drop_block"`**

`"adaptive"` is the thinking type that the Claude API beta setting `prefix_mismatch_behavior: "drop_block"` needs in order to drop invalid thinking blocks (header `anthropic-beta: thinking-binding-controls-2026-08-01`):

```json
{
  "thinking": {
    "type": "adaptive",
    "block_binding": {
      "prefix_mismatch_behavior": "drop_block"
    }
  }
}
```

Requests that use `"disabled"` or `"between_tools"` have thinking off. Moving them to `"adaptive"` would turn thinking on and add output tokens. For those requests, and anywhere the setting can't be sent, take the invalid thinking blocks out of the history by hand.